When settings supplied by an app, or read from a user, project or local file, fail to load or get skipped, TypeScript Agent SDK v0.3.330 or later can raise a warning that spells out what to do in its `content` field. Silence is no proof that every value is valid, since the warning does not cover all invalid values. To recognize it, check for an `SDKInformationalMessage` (`subtype: "informational"`) warning whose `tag` equals `settings_not_in_effect`.